Three teams run self-hosted Claude Managed Agents behind different model gateways. The first team's gateway takes Claude API requests but has model IDs of its own, so that team picks `anthropic-messages`, as it also would for short-lived tokens or a credential in another header. The second gateway expects InvokeModel requests in Amazon Bedrock's format, which calls for `bedrock-invoke`. The third handles `rawPredict` requests as Claude Models on Google Cloud (Google managed) does, which means `vertex-raw-predict`. All three teams put their choice in `inference.gateway.format` and set `inference.provider` to `gateway`.